**Should my event parser throw if it sees a permission reason code that isn't in my enum?**

I'm logging tool permission checks from Claude Managed Agents sessions, and I mapped the known values to a strict enum. Failing on anything else seems safest.

**Answer:** Don't throw. In Claude Managed Agents (beta), tool-use events can carry an `evaluation` object, whose `type` names the permission policy that produced the outcome. Under the `auto` policy, it also includes a `reason_code` such as `high_risk` or `indeterminate` when the outcome is `ask` or `deny`. Your client should tolerate a value it doesn't recognize in either `evaluation.type` or `reason_code`. Give your parser a fallback branch for both fields so an unfamiliar value doesn't stop it. The call's outcome is also in the top-level `evaluated_permission` field, which is `"allow"`, `"ask"`, or `"deny"`.